A Qt desktop program on Linux that calls the Zoom Video SDK has to link the native SDK library along with its GUI and audio dependencies. In the Zoom plugin's SDK Wrappers and GUI Integration guide, the SDK is referenced by file path as `${CMAKE_SOURCE_DIR}/lib/libvideosdk.so`. Qt comes in as `Qt6::Core` and `Qt6::Widgets`, while audio is covered by `${ALSA_LIBRARIES}`. All of them are passed in a single `target_link_libraries` call whose target is the executable `VideoSDKQtDemo`.